Consider a job that calls the Claude API every three hours with the same long system prompt. Its cached prefix is gone by each run, since even the longer of the two cache lifetimes lasts one hour, and changing the `ttl` value in `cache_control` does not solve that directly. The job can simply take the cold miss. If a warm entry matters, the remedy for start-to-start gaps above an hour is scheduled cache pre-warming, meaning re-warming the entry on a timetable.